Leave a member tool unmentioned when declaring Claude's `computer_toolset_20260801` toolset, and it stays switched on and is not deferred for tool search. Those defaults, `enabled` at `true` and `defer_loading` at `false`, apply to each of the 17 computer use members. Only the exceptions need listing, each under its own member name. In the following entry, `middle_click` is withheld and the other 16 are untouched:

```json
{
  "type": "computer_toolset_20260801",
  "configs": {
    "middle_click": { "enabled": false }
  }
}
```

The optional parameter that holds these per-member overrides is `configs`.